Environments on a self-hosted Claude Managed Agents server are created by administrators, but they are visible more widely. Anyone signed in with the `developer` or `user` role sees all of them in the server's browser console. Administrators can also open an environment's **Workers** tab to see its workers, which are what run a blank agent's built-in tools such as `bash`.